Signing up a one-person wedding planner currently triggers the same provisioning job as signing up a large venue chain: profile, project, bucket, key. The maker of this event-planning assistant, which serves Claude through Amazon Bedrock, suspects the small accounts need far less.

The long path exists for Enterprise Frontier Safeguards (EFS), which isolates each end customer in their own Bedrock project and keeps retained prompts and responses in customer-controlled storage. An end customer who doesn't use EFS needs no project. Create their user profile, the record that identifies them to Anthropic, without the attestation, and send only that user profile ID with their requests. If their requests are retained, Amazon stores and reviews them.

One account-level step remains if the planner will get Claude Fable models or Claude Opus 5.6: the platform sets its retention mode to `aws_review` in each Region that it uses.